**What values can `injection_location` take on a self-hosted Claude Managed Agents server? I'd like the secret to go into a JSON request body.**

Only one value is accepted, and it isn't the body. For an environment variable credential, where the sandbox holds a placeholder and the egress gateway supplies the real secret, your server requires `injection_location` to be exactly this in JSON:

```json
{"header": true}
```

The field is mandatory. Leaving it out or sending something else breaks one of the server's rules, and the request is refused with a `400` error that names the field. The gateway, `cma-egress`, behaves the same way at request time: it writes a secret only into a request header and never into a URL or a body. Unless you list more headers, that header is `Authorization`.